**Two `use` lines for polling and matching Claude batch results in Rust**

To compare a batch's status against `Ended`, match on each result and inspect why a message stopped, a program written against the Anthropic Rust SDK for Claude's Message Batches API draws on two paths. The stop reason enum, `StopReason`, is found in `anthropic::types::messages`. The status and result types, along with `BatchCreateRequest` and `BatchCreateRequestParams` for building entries, are one level deeper in `anthropic::types::messages::batches`.

```rust
use anthropic::types::messages::batches::{MessageBatchProcessingStatus, MessageBatchResult};
use anthropic::types::messages::StopReason;
```